**Web search and the 5-minute write after tool results**

Web search, like other Claude API server tools, inserts a prompt-cache write of its own. The write has a 5-minute TTL, lands after the tool results, and happens only when the request already uses caching. Because the developer placed no `cache_control` marker at that position, it can look like a bug. It is expected behavior and does not invalidate the cache. The `usage.cache_creation` breakdown helps identify it, with `ephemeral_5m_input_tokens` covering 5-minute writes.